`arn:aws:iam::804820989669:root` is the principal named in the trust policies of roles such as `anthropic-efs-${RoleDigest}-ingest` (RoleDigest is the 20-character value that makes a stack's role names its own) in the Enterprise Frontier Safeguards (EFS) CloudFormation template for a customer-held Amazon S3 bucket. Conditions narrow that principal to Anthropic's broker roles:

```yaml
ArnLike: {"aws:PrincipalArn": "arn:aws:iam::804820989669:role/anthropic-storage-broker-*"}
```

A broker role that assumes one of the customer's roles must also belong to Anthropic's AWS organization (`aws:PrincipalOrgID`), send the stack's external ID, and present a source identity that the target role accepts.